Client relationships that an advisory firm has built on a platform can go along with the advisor into Claude while staying under the firm's existing permissions and controls, according to a quote in Anthropic's announcement of Claude for Financial Advisors. The quote framed this as giving firms more ways to put trusted client data to work for the people they serve. The platform it referred to is Salesforce.